The link between a Claude Console organization and a Claude Max or Ultra plan, which delivers the plan's monthly Claude API credits, ends when the subscriber upgrades to Claude Team. It doesn't carry over to the new plan. A Team owner can claim the team's API credits only after the Team plan has been active for 7 days. Claiming happens on claude.ai under **Organization settings > Billing**, in the **API credits** section.